**Briefing: the Descope plugin in the Claude marketplace**

Descope is a plugin in the Claude marketplace that bundles skills for working with Descope authentication. The marketplace files it under three categories: Engineering, APIs and Code.

**Scope.** The listing describes the plugin as "Descope authentication skills" and names these areas:

- integration
- migration from Auth0, Okta, WorkOS, Stytch, PingOne, Frontegg and FusionAuth
- Terraform
- FGA (fine-grained authorization) schemas
- security review
- BYOS ("Bring Your Own Screen") custom UI
- Descope flows

**Developer tier.** The plugin carries the Verified tier. In the marketplace's words, "Verified plugins come from developers whose identity Anthropic has verified."

**Included skills.** Under "What's included", the listing shows six skills by name: `auth-review`, `auth0-to-descope`, `azure-ad-b2c-to-descope`, `descope-auth`, `descope-byos-builder` and `descope-fga-schema`.

**The security review skill.** Of those six, `auth-review` is the one that matches the security review area. It carries out a static security review that looks for vulnerabilities in both authentication and authorization. A user can call it directly by invoking `/auth-review`. It is also intended for requests phrased in ordinary language, such as asking to audit auth, to find identity breaches, to review access control, or to hunt for IDOR (insecure direct object reference) flaws.